People learn their way around a product through cohesion and consistency, and the words in an interface act as its signposts. For that reason an action should not change its name partway through a flow: pressing "Publish" leads to a toast message reading "Published." This reasoning and example are given to Claude by the frontend-design skill, part of the Frontend Design plugin in Anthropic's claude-plugins-official repository.